GetResource fetches a single resource attached to a Claude Managed Agents (beta) session, while ListResources lists the session's attached resources. DeleteResource uses the same path as GetResource and removes that resource from the session.

```
GET    /v1/sessions/{session_id}/resources                 ListResources
GET    /v1/sessions/{session_id}/resources/{resource_id}   GetResource
DELETE /v1/sessions/{session_id}/resources/{resource_id}   DeleteResource
```